**What does the SDK tool runner take off my plate?**

*A colleague keeps saying "use the runner" for our Claude integration. I like seeing every step myself. What exactly would I hand over?*

The tool runner is an SDK helper that executes tools automatically when Claude calls them. You would hand over three jobs:

- driving the `tool_use` loop, meaning the repeated Messages API requests while Claude keeps asking for tools
- formatting the tool results
- retries

It does this in much less code than manual handling, which makes it the better choice for most use cases, so your colleague's default is sound. The exception is async tools, whose calls can still be running after a response ends. The runner doesn't support them, and neither does the basic manual loop, so they need a dedicated async loop.